**Q: Can Claude save its output straight to Box with the Box connector, or do I copy it over myself?**

It can save directly. With the Box connector for Claude, new files and updated files can both be written straight to Box, and that includes Claude Docs. The connector also lets you preview content beside the conversation and ask for revisions. One condition applies: uploading or downloading binary files works only after an administrator has enabled the relevant Box MCP Server tools.